# Summarizing a Web Page with Claude Haiku: The Three-Step Pattern

The Claude Cookbook recipe "Summarizing web page content with Claude Haiku", published on March 13, 2024, turns a URL into a short written summary. It is written in Python and divides the work into three steps:

1. Your own code downloads the page at the URL.
2. The downloaded content is placed inside a prompt that asks for a summary.
3. The prompt goes to Claude Haiku through the Claude API, and the reply holds the summary.

Claude appears only in the third step. What it receives is the page's content, already retrieved by the application.

Setup comes before any of the three steps. The Anthropic Python library, whose package name is `anthropic`, is installed with `pip install anthropic`; inside a notebook the same command is written `%pip install anthropic`. The program then imports the `Anthropic` class and creates a client, which is the object that sends requests to the Claude API. The model is chosen by its ID, and the recipe keeps the ID of Claude Haiku, `claude-haiku-5-5`, in a constant:

```python
from anthropic import Anthropic

client = Anthropic()
MODEL_NAME = "claude-haiku-5-5"
```

The third step is a single call to `client.messages.create`. It takes three arguments in this recipe: `model` receives the constant, `max_tokens` is set to 2048, and `messages` is a list holding one user message whose content is the prompt string built in step two.

```python
messages = [{"role": "user", "content": prompt}]
response = client.messages.create(model=MODEL_NAME, max_tokens=2048, messages=messages)
```

The summary is read from the text blocks in `response.content`.